**Q: Could someone post a minimal Python skeleton for a custom tool in the Claude Agent SDK? I learn best by copying something small.**

Import `tool` and `create_sdk_mcp_server` from `claude_agent_sdk`, decorate an async function with the tool's name, description and input schema, and return a `content` array. Then wrap the tool in an in-process MCP server.

```python
from typing import Annotated, Any
from claude_agent_sdk import tool, create_sdk_mcp_server


@tool(
    "get_temperature",
    "Get the current temperature at a location",
    {
        "latitude": Annotated[float, "Latitude coordinate"],
        "longitude": Annotated[float, "Longitude coordinate"],
    },
)
async def get_temperature(args: dict[str, Any]) -> dict[str, Any]:
    return {"content": [{"type": "text", "text": "..."}]}


weather_server = create_sdk_mcp_server(
    name="weather",
    version="1.0.0",
    tools=[get_temperature],
)
```

Replace the `"..."` with your real result. This code only defines the tool and its server. To run it, you still have to pass `weather_server` to `query`.